Before emailing the infrastructure group, a developer on a ferry-timetable assistant needs to spell out what kind of signing certificate to ask for. The company issues certificates through its own PKI, and this one will be registered as the CA of an MCP tunnel on Claude Platform (research preview) with `POST /v1/tunnels/{tunnel_id}/certificates`.

The request should list these conditions:

- One certificate, PEM-encoded, no larger than 8 kB.
- Within its validity period.
- A `BasicConstraints` extension with `CA:TRUE`, marked critical.
- A `SubjectKeyIdentifier` extension.
- `KeyUsage` that includes `keyCertSign`.

The critical marking deserves its own sentence in the email, because `CA:TRUE` alone does not satisfy the rule. The key must also be RSA 2048-bit or larger, or ECDSA P-256 or larger, with a SHA-256 or stronger signature. Certificates generated by the tunnel's setup component meet these conditions automatically.